Right after moving his app to a new domain and updating the notification address, Omar sees an unfamiliar POST in his logs. It carries no meeting details, only a short random-looking string, and he wants to know whether it matters.

It does. According to the Zoom plugin's webhook server example in Anthropic's knowledge-work-plugins repository, Zoom sends a CRC (Challenge-Response Check) validation request whenever a webhook URL is added or changed, and the server must respond within 3 seconds. The request is a POST whose JSON body has the event name `endpoint.url_validation`, a `plainToken` inside `payload`, and an `event_ts` timestamp:

```json
{
  "event": "endpoint.url_validation",
  "payload": {
    "plainToken": "qgg8vlvZRS6UYooatFL8Aw"
  },
  "event_ts": 1654503849680
}
```

Omar's change of address triggered it. His server can spot the request by testing `event === 'endpoint.url_validation'` and then answer with the token and its hash.